**Keeping count of open runs from the client**

To know which dynamic workflow runs a Claude Managed Agents (beta) agent still has open, connect to the session's stream before sending the `user.message` with the request, then maintain a set of run IDs. Seeing `workflow_run.error` is no reason to drop an ID, because the run has not ended at that point. This Python helper, called for every streamed event, adds an ID on `workflow_run.created` and removes it only on `workflow_run.status_ended`:

```python
def track(event, open_runs: set[str]) -> None:
    if event.type == "workflow_run.created":
        open_runs.add(event.workflow_run_id)
    elif event.type == "workflow_run.status_ended":
        open_runs.discard(event.workflow_run_id)
```